A cloud admin may be tempted to adapt commands to local conventions, for instance by renaming a role. Linking a cloud account to an Anthropic organization leaves no room for that, because the verification step checks for exactly what the Verification Portal shows. The commands must be run unchanged and in the same account whose ID was entered. This step is the granting of verification access.